The social-content-engine skill is one of the skills in Anthropic's small-business plugin, kept in the GitHub repository anthropics/knowledge-work-plugins. It comes with a reference file, `reference/gotchas.md`, that collects the skill's common failure modes. Every entry follows the same pattern: it names the mistake, explains why the mistake matters, and then contrasts a bad example with a good one. The entries cover topics such as rebuilding the content calendar and restating a Shopify price from memory.